Three uploads of a hotel group's housekeeping plugin failed in one week, each with a different status code. The developer wants a small function that decides when sending again is safe.

For a single upload request to the Plugins API on Claude Platform (Create a plugin or Create a version), the response tells whether the files were stored:

- `400`, `401`, `403`, `413`: not stored. Fix the cause.
- `429`: not stored. Wait for the time in `retry-after`, then send the upload again.
- `503` with `error_code: "registration_pending"`: stored. The registration of its skills has to be run again.
- Any other `5xx`, or no response: possibly stored. Find out before resending.

These rules cover one request. The SDK retries by default and can send several, so an earlier attempt might have stored the upload whatever the last response says.